# Approval state and the hours ladder in `quote-build`

In Anthropic's claude-for-manufacturing plugin, a geometry estimate records a part's stock, datums, features, setups and operations. The `rfq-to-quote` skill emits it at its design step, or an estimator types it by hand, and `quote-build` consumes it. These skills form Chain 1, the RFQ-to-quote chain. Gate 3 is the point at which the estimator rules on the estimate. `quote-build` finds hours on a ladder of sources, where rung 3 covers hours derived from the model and rung 4 is first principles.

The field `approval.status` governs rung 3 line by line. While it reads `draft`, rung 3 is blocked for that line, which keeps hours from an unconfirmed model out of the quote. One exception exists: the estimator may say in the run that those hours can be used. The internal sheet, the plant's own document, then records who said so and that the model was unconfirmed. A status of `declined` also blocks rung 3, and the ladder runs without it. Under `confirmed`, a datum whose `basis` is `inferred` proceeds, because the estimator already ruled on it at Gate 3.

Traceability can close rung 3 as well. A model with `origin` set to `adapted_from_prior` and a null `base_model_ref` blocks that rung for the line, since nobody can check an adaptation that does not name what it was adapted from.

Sometimes a line has neither a geometry estimate nor a routing for the current revision. `quote-build` degrades here instead of stopping. After Gate 3, the ladder begins at closed-job actuals if any exist, and otherwise at first principles, labelled as such. The internal sheet states that the design step did not run and gives the reason.